Adding a second tool server to a warehouse robotics dashboard seemed simple: the developer wrote each destination in the proxy's YAML file as a dashed list item. Now the proxy exits with:

```
cannot unmarshal !!seq into map[string]string
```

The proxy for MCP tunnels on Claude Platform, a research preview feature, expects `routes` to be a YAML map from a name to an upstream address. A list is a sequence, which is what `!!seq` in the error refers to. The accepted shape is:

```yaml
routes: { name: http://host:port }
```

Several routes can be written as keys in block style, without dashes:

```yaml
routes:
  mcp: http://your-mcp-server:8080
  auth: http://your-auth-server:8080
```

After rewriting the list as a map, restart the proxy, for example with `docker compose restart mcp-proxy`.